`Get*` and `List*` reach both content and records on Claude Platform on AWS. As IAM wildcards in `AnthropicReadOnlyAccess`, `AnthropicInferenceAccess` and `AnthropicLimitedAccess`, they open file contents, skill contents, batch results, session conversation history and memory store contents in every workspace. Readable records include each agent and environment, every user profile in the account, and the organization's usage and cost data. The organization's Activity Feed is readable too, if the Compliance API is on.